**Near-miss report: a CMEK key appeared on an AWS cleanup list**

**What happened.** An engineer tidying an AWS account listed a KMS key with the alias `anthropic-cmek` for deletion. A reviewer recognized it as the customer-managed encryption key (CMEK) attached to a Claude Platform workspace and struck it from the list.

**What was at stake.** When a CMEK key is deleted, Anthropic can't recover the data that the key protects. This is true on Claude Platform and on Claude Enterprise.

**The engineer's proposed fallback, and why it fails.** The plan was to create a new key if anything broke. On Claude Platform, a key is added to the organization's **Encryption keys** list in the Claude Console and then attached to a workspace selected on the Data retention page. That attachment is permanent, so the workspace's key can be neither removed nor swapped for another.

**How the reviewer knew the key was live.** The admin's setup notes recorded the Console message **Workspace settings updated.**, which appears when the attachment is made. The reviewer also checked the AWS audit log, because Anthropic's calls to a key show up in the cloud provider's audit log once the key takes effect.

**If this had been Claude Enterprise.** The exposure would have been wider. Claude Enterprise accepts a single key, applies it to the whole organization, and allows no removal or replacement after it is added. The key there protects data written from the time it was added onward, so a deletion would put that data out of reach.

**Follow-up.** The team now excludes CMEK keys from cleanup lists and records each key's ARN beside the workspace or organization that uses it.